**Code review: an enrollment URL script for Claude Platform on AWS**

A pull request adds a shell script to a service that runs on Claude Platform on AWS. The script calls Create Enrollment URL in the beta User Profiles API to get a Verification Portal link for an end customer. The submitted command:

```bash
curl https://api.anthropic.com/v1/user_profiles/$USER_PROFILE_ID/enrollment_url \
    -X POST \
    -H 'Content-Length: 0' \
    -H 'anthropic-version: 2026-10-21' \
    -H "Authorization: Bearer $ANTHROPIC_API_KEY"
```

**Comment 1, host and authentication.** This is the `api.anthropic.com` form of the request, an empty-body POST with a Bearer API key. Our service is on Claude Platform on AWS, where the request goes to the regional AWS host and is signed with SigV4. Even for a service on the Claude API this command would be the wrong choice, because there an action URL is created instead of an enrollment URL. Please replace it with:

```bash
curl https://aws-external-anthropic.$AWS_REGION.api.aws/v1/user_profiles/$USER_PROFILE_ID/enrollment_url \
    -X POST \
    -H 'anthropic-version: 2026-10-21' \
    --aws-sigv4 "aws:amz:$AWS_REGION:aws-external-anthropic" \
    --user "$AWS_ACCESS_KEY_ID:$AWS_SECRET_ACCESS_KEY" \
    -H "x-amz-security-token: $AWS_SESSION_TOKEN" \
    -H "anthropic-workspace-id: $ANTHROPIC_AWS_WORKSPACE_ID"
```

**Comment 2, headers.** The endpoint accepts three optional headers: the strings `anthropic-version` and `anthropic-workspace-id`, and `anthropic-beta`, an array of AnthropicBeta values. The AWS command above sends the first two and omits `anthropic-beta`.

**Comment 3, path parameter.** `$USER_PROFILE_ID` fills `user_profile_id`, the only path parameter. Confirm that the variable holds the user profile's own ID, which has the form `uprof_...`, and not our internal customer number.